Meera wrote a short command to log each prompt and is preparing it for an insurance office's Windows PCs, none of which have Git installed. She assumes that in a Claude Desktop on 3P task the command executes inside the virtual machine, so the PC's own tools wouldn't matter.

The command is a hook, which runs at a set point in a session, and her assumption is wrong. On a device without Git for Windows, Claude Code runs a hook in PowerShell when the hook sets neither `shell` nor `args`. Hooks in tasks run the same way, on the device itself and not in the virtual machine.

Meera has three supported routes: install Git for Windows to keep a Bash hook, write the hook in exec form with `command` and `args` so that no shell runs, or keep it in PowerShell with `"shell": "powershell"` and `"onFailure": "block"`.